**Reusing servers already set up in another app**

Callum has a dozen MCP servers configured in Cursor and two more in Claude Desktop. One of them misbehaves, and he has started copying JSON entry by entry so that he can examine it in the MCP Inspector.

Hand-writing isn't required. The Inspector keeps its servers in a catalog, a writable file that defaults to `~/.mcp-inspector/mcp.json`, and the Inspector's web client offers three kinds of import:

- an existing client config from Claude Desktop, Cursor, Cline or VS Code;
- a registry `server.json`;
- a server, from its Server Card.

Running `mcp-inspector` with no mode flag opens the web client, since `--web` is the default. Callum imports both client configs there. A file passed with `--config` is different: it is read-only, never written, and not editable in the web UI.